**On Amazon Bedrock, which folder in the sandbox holds my agent's memories? I can't find a mount path.**

There is no mounted folder on that platform. With Claude Managed Agents on Amazon Bedrock, the agent reaches a memory store through memory tools that the service runs, not through a directory mounted in the sandbox. A memory store is the beta feature that holds information an agent carries from one session to another.

If your agent's instructions tell it to look for memories at a sandbox path, revise them for Bedrock. To set up memory stores there, follow AWS's documentation. The beta header also differs on Bedrock: memory store requests use `managed-agents-2026-04-01`, and you shouldn't send `agent-memory-2026-07-22`.